**Checking coverage before recommending a tool**

An operations manager has been asked whether connecting the company's Sequence billing data to Claude would help the finance team. He wants to know which areas of work it covers before he says yes.

The Sequence connector for Claude, which lets Claude work with Sequence billing and revenue data, has five key features:

1. **Look up customers:** find customers and their aliases and pull account details.
2. **Track invoices:** review invoices for outstanding and overdue revenue.
3. **Inspect billing setup:** explore billing schedules, products and price lists.
4. **Review credit notes:** check credit notes and adjustments alongside their related invoices.
5. **Report on revenue:** pull invoiced revenue for reporting and analysis.

He can compare those five areas with the questions his team asks each week and see where the connector applies.